Python code that Claude runs with the Anthropic API's code execution tool sits in a Docker container without network access, so it cannot call an external API to fetch data or send results. A developer still needs a route for inputs such as a CSV file and for outputs such as a plot. The main route in both directions is the Files API.